A team that chats in Slack is covered by an MCP server included with the product-management plugin from Anthropic's knowledge-work-plugins repository. Microsoft Teams is not among the included servers but is named as an alternative for the same category. That category is chat, and the plugin's files refer to the connected tool with the placeholder `~~chat`.